At a game studio, a tools programmer is building an internal assistant that helps colleagues find their way around the Claude Platform documentation. His workaround is a hand-typed list of documentation links that he feeds to the language model, and maintaining it has become a chore. He needs an index of the docs in a form suited to a model.

Claude Platform provides llms.txt for this purpose. It is an LLM-optimized index of the documentation, where LLM stands for large language model. The file sits at the root of the platform site:

https://platform.claude.com/llms.txt

He fetches that URL and gives its contents to his assistant in place of the homemade list. An index is the right tool here because his goal is locating documentation. The separate API primer for Claude ingestion is a concise API guide.